Yuki starts a long task in Claude Code, switches to answering email, and returns twenty minutes later to find that it stopped early to ask for approval. She wants to be told when her attention is needed.

The claude-automation-recommender skill in the claude-code-setup plugin recommends two Notification hooks, which are commands that run when Claude Code sends notifications, each filtered by a matcher for one notification type.

With the `permission_prompt` matcher, the skill recommends playing a sound, sending a desktop notification or logging permission requests. The value is that a multitasking user never misses a permission prompt, which is what happened to Yuki.

With the `idle_prompt` matcher, which fires when Claude is waiting for input (60+ seconds idle), the skill recommends playing a sound or sending a notification, so that she knows when Claude is ready for her input.